**Questions and answers about Jedox for Claude**

*Which tools come with the Jedox plugin in the Claude marketplace?*

There are three of them. In the order that the marketplace page gives them, they are `create_trial`, `gateway_status` and `get_trial`.

*What does the plugin connect Claude to?*

It links Claude with Jedox. The product is software for performance management and for FP&A, meaning financial planning and analysis, and it is presented as AI-driven.

*Who calls Jedox "the most adaptable" product of its kind?*

That wording belongs to the marketplace listing, which describes Jedox as "the most adaptable AI-driven FP&A and performance management software." A shorter tagline at the top of the same page drops the superlative and reads "Adaptable AI-driven FP&A and performance management software."

*How can the three tool names be remembered?*

One pair concerns trials by name: `create_trial` and `get_trial` differ only in their first word. The third, `gateway_status`, stands apart from that pair and falls between the two when the names are sorted alphabetically.

*Where is the listing, and how is the plugin added?*

The Jedox page is at claude.com/marketplace/plugins/jedox. It offers a link labeled "Add to Claude," which opens in a new tab.